Outputs left in a notebook in the anthropics/claude-cookbooks repository are not an oversight; they are kept on purpose, for demonstration. A notebook there is also expected to deal with a single concept and to be tested so that a top-to-bottom run finishes with no errors. The Claude Cookbooks CLAUDE.md states these expectations as its notebook rules.